A systems administrator once set up an automated process, left it running, and learned months later that it had stopped working. Now she asks every automation vendor whether its interest ends when the workflow is built.

Tines, a workflow orchestration and automation platform that uses Claude in Amazon Bedrock, frames its purpose more widely than the build step. Stephen O'Brien, who leads the Product team at Tines, said in Anthropic's case study: "Our mission is to power the world's most important workflows, which means helping teams across the full lifecycle—allowing them to build and iterate workflows, operationally run them in the background, and monitor them over time to ensure things are healthy." His account has three stages: building and iterating, running in the background, and monitoring health over time. The third is the one she was asking about.